`GET /v1/compliance/transparency_log/inclusion?leaf_index={index}` fetches an inclusion proof for an Access Transparency event from the transparency log, which is in beta on the Compliance API. The `leaf_index` parameter is a required integer, zero or greater, giving the event's position in the log. An optional string parameter, `organization_id`, is also accepted. This curl request asks for position 41:

```bash
curl --fail-with-body -sS -G \
  "https://api.anthropic.com/v1/compliance/transparency_log/inclusion" \
  --data-urlencode "leaf_index=41" \
  -H "x-api-key: $ANTHROPIC_COMPLIANCE_ACCESS_KEY" \
  -H "anthropic-version: 2026-10-21"
```